Three values from the WorkOS setup flow, the SSO setup flow in a Claude organization's settings, have to be entered into OneLogin when it serves as Claude's identity provider. They are the Audience (EntityID), the ACS (Consumer) URL, and the ACS URL Validator, which may be written as a regex or as an exact match of the ACS URL. Admins on Team plans, Enterprise plans, and Console organizations with a parent organization enter them in the Claude app's Configuration tab in OneLogin.